**Q: What format does an inline MCP server take in a Claude Code subagent file? Can it be remote, or only a local process?**

If you've written a server entry in `.mcp.json`, you already know the format, because inline definitions under a subagent's `mcpServers` frontmatter field follow that same schema. The server's name is the key, and its settings are nested beneath it. Four transport types are supported: `stdio`, `http`, `sse`, and `ws`, so remote HTTP and SSE servers work as well as local ones. Here is a `stdio` server keyed as `playwright`:

```yaml
mcpServers:
  - playwright:
      type: stdio
      command: npx
      args: ["-y", "@playwright/mcp@latest"]
```